**`command not found` or `not recognized` for `claude`**

These two messages can appear after installing Claude Code, when the shell is asked to run `claude`, for example with this check in a new terminal window:

```bash
claude --version
```

Either wording has the same fix, which is to verify the PATH. A working installation of Claude Code responds to the check with a version number instead of an error.